**Q: Should I string-match the error message to detect "can't sign out the primary owner," or is there a proper field?**

There's a field: `error.details.error_code`. The Claude Enterprise Admin API's beta sign-out endpoint, `POST /v1/organizations/users/{user_id}/sign_out`, uses the standard Claude API error shape and nests the specific code under `details`. A 400 for the primary owner looks like this:

```json
{
  "type": "error",
  "error": {
    "type": "invalid_request_error",
    "message": "...",
    "details": {
      "error_code": "cannot_sign_out_primary_owner"
    }
  },
  "request_id": "req_018EeWyXxfu5pfWkrYcMdjWG"
}
```

Branch on that value to separate this case from the other coded 400, `organization_not_enrolled_in_beta`, which means the endpoint isn't available to your organization.